An owner may one day want to cut off an integration's access while keeping their own login intact. That is impossible if the integration was set up with the owner's username, password or personal OAuth session, since revoking it would lock them out of their account too. The alternative, on platforms that support it, is a dedicated integration user or a scoped token linked to one. This is the approach that the build-connector skill in Anthropic's Small Business plugin directs Claude to take.